An intern building an internal dashboard has been asked to add two buttons beside each certificate in a table: one that opens its details and one that retires it. The certificates belong to tunnels on the Claude platform, and he needs to know which values each button must send.

The Tunnels API needs two identifiers in the path: `{tunnel_id}` for the tunnel and `{certificate_id}` for the certificate. Get Tunnel Certificate retrieves a single certificate:

```
GET /v1/tunnels/{tunnel_id}/certificates/{certificate_id}
```

Archive Tunnel Certificate archives it with a POST to the same path plus `/archive`:

```
POST /v1/tunnels/{tunnel_id}/certificates/{certificate_id}/archive
```

Each table row therefore has to carry both IDs. Both requests require the `anthropic-beta: mcp-tunnels-2026-06-22` header. The Tunnels API is in research preview, so these endpoints may change without a deprecation period.